**Q: What do I export in my shell so the Anthropic SDK's Microsoft Foundry client finds its key and endpoint without hardcoding?**

The Foundry client automatically reads three environment variables if they are defined:

* `ANTHROPIC_FOUNDRY_API_KEY` holds your API key.
* `ANTHROPIC_FOUNDRY_RESOURCE` holds your Foundry resource name.
* `ANTHROPIC_FOUNDRY_BASE_URL` holds a full base URL, such as `https://example-resource.services.ai.azure.com/anthropic/`, as an alternative to the resource name.

The client needs the key plus either the resource name or the base URL:

```bash
export ANTHROPIC_FOUNDRY_API_KEY="your-key"
export ANTHROPIC_FOUNDRY_RESOURCE="example-resource"
```

C# is the exception. `ANTHROPIC_FOUNDRY_BASE_URL` can stand in for the resource name in every SDK except the C# one, so C# projects should set `ANTHROPIC_FOUNDRY_RESOURCE`. Keep the real key out of version control.